**Send file content**, a switch in the beta file checks of Inference hooks for Claude Enterprise, governs file frames only, meaning the messages that describe uploads to an organization's AI security server. Leaving it off does not affect prompt frames. While **Check prompts and tool calls** is on, its default, a prompt frame can hold text extracted from a file that the server allowed. Turning that second switch off stops the extracted text. It also means that members' prompts, tool calls, and text that an app puts in a message are neither sent nor checked.